A person's sign-in, when used to create a scheduled deployment (an agent run at set times) on a self-hosted Claude Managed Agents server, makes the runs act as that person. They get the default access of the `user` role, and that holds even when the creator is an administrator. If the runs require a subagent, skill, or memory store that belongs to another person, the server still saves the scheduled deployment but refuses each of its runs.